`/research <topic>` is a slash command in the research-agent demo, a multi-agent research system in Anthropic's claude-agent-sdk-demos GitHub repository. The command is defined in the Markdown file `research-agent/.claude/commands/research.md`. That file opens with YAML frontmatter, the block of metadata between two `---` lines, which sets two fields:

```yaml
---
description: Start a focused research session on any topic
argument-hint: "<topic>"
---
```

The `description` field states what the command does, and `argument-hint` shows that the command takes a topic as its argument.